An online course platform receives lecture videos, scanned handouts and Word files from instructors, and its developer has been pricing a separate conversion service for each format. An agent in a Claude Managed Agents (beta) `cloud` environment finds tools for these jobs pre-installed in its sandbox.

Audio and video go through `ffmpeg`, and images through ImageMagick (`convert`, `identify`). Documents can be converted with `pandoc`, and Office files with headless LibreOffice. PDF processing comes from the Poppler utilities `pdftotext` and `pdftoppm`, along with `qpdf`. For typesetting a worksheet, TeX Live supplies `pdflatex`, `xelatex` and `latexmk`.

Scanned handouts can be read with `tesseract`, the optical character recognition tool. It ships with English language data, a detail to weigh if instructors upload scans in other languages.